**Can Claude stream an answer and still cite documents?**

Yes: streaming and citations work together in the Claude API. A client that already displays text as it arrives is listening to the right events, since citations come through the same `content_block_delta` events as the words. What separates the two is the inner `type` of the `delta` object. Pieces of text are labeled `text_delta`, and citations are labeled `citations_delta`.